The owner of a bakery with three shops remembers that her managers settled on new wholesale prices in a recorded call last week. She cannot recall the figure, or which of several calls it came up in.

Search and recall is one of the abilities that the Wispr Flow integration gives Claude. The Wispr Flow listing in the Claude marketplace uses nearly her situation as its example question: "What did we decide about pricing last week?" Given a question like that, Claude does three things: it finds the meeting, reads the transcript and answers.

If the call was captured in Wispr Flow and her account is connected to Claude, she types the question in plain words. She doesn't have to identify the recording first, because locating the meeting is part of what Claude does.